A long-running agent built on Claude Platform can run out of context partway through a task. When that agent has a large set of tools or has taken many turns, there are two places to look for the tokens. One is the set of tool definitions, the schemas that describe each tool. The other is the accumulated `tool_result` blocks, which hold tool output from earlier turns. Each of them counts against the context window.